On his first week at a bicycle manufacturer, a supply planner is given access to the company's MotherDuck data warehouse and no map of it. He does not know what it holds, and he wants to check whether an AI assistant would have any means of looking around.

The MotherDuck integration in the Claude marketplace, which connects AI assistants to a MotherDuck data warehouse, publishes its tool names on its listing. Five of them bear on his question. Four start with "list": `list_databases`, `list_shares`, `list_tables` and `list_columns`. The fifth is `search_catalog`. They are the first five of the fifteen tools that the listing names, and they fit its statement that users can explore their data using natural language. He can read the full set on the listing before selecting "Add to Claude".